**Q: Our release pipeline holds `skills.create` and `skills.delete`. It made the skill fine, then got a 403 when pushing the next version. What's missing?**

`skills.update`. In Claude Models on Google Cloud (Anthropic managed), adding and removing a skill's versions is governed by that one permission, which authorizes two routes:

```
POST /v1/skills/{skill_id}/versions
DELETE /v1/skills/{skill_id}/versions/{version}
```

The permissions your pipeline has act on the skill as a whole: `skills.create` covers `POST /v1/skills`, and `skills.delete` covers `DELETE /v1/skills/{skill_id}`. Neither extends to versions, so a step that removes a single version would hit the same HTTP 403. The predefined roles `roles/claude.user` and `roles/claude.admin` include `skills.update`, while `roles/claude.viewer` doesn't.